# Troubleshooting: Claude Code's context fills with unrelated material in a monorepo

**Symptom.** Sessions in a large repository use many tokens, and Claude's results are weaker than expected.

**Likely cause.** Repository size is not a limit for Claude Code. The trouble is that defaults tuned for smaller projects can, in a multi-package monorepo or a repository of millions of lines, pull in instructions and file reads unrelated to the task. The fixes below scope Claude to the code the task involves.

**First check.** Run `/context all` and read the list under **Memory files**. It confirms which CLAUDE.md instruction files have loaded.

**Instruction files from packages you never work in appear in the list.** Use the `claudeMdExcludes` setting, which skips CLAUDE.md files by path or glob pattern so that they never load. The exclusion list is static. If your focus moves between packages from day to day, start Claude from the relevant package's directory instead of editing exclusions.

**A relevant file has grown too long.** The `/doctor` checkup is the tool for trimming a CLAUDE.md file that is already checked in.

**Claude opens build output, generated code or vendored dependencies.** This calls for a different setting. `claudeMdExcludes` concerns CLAUDE.md files, whereas `Read` deny rules in `permissions.deny` block Claude from opening those kinds of files.

**Claude scans file after file to locate a function.** Install a code intelligence plugin. With one in place, Claude can look up where a symbol is defined, or what calls it, through the language server instead of scanning files.